Priya, the office manager at an architecture firm, is asked by a colleague whether an add-on for shortening links must be safe and stable simply because it appears in Claude's marketplace. She checks before answering.

The Bitly plugin's listing at claude.com/marketplace/plugins/bitly carries a warning on exactly this point: "Only use plugins from developers you trust." It gives the reason too. Anthropic does not control which tools developers make available, and it cannot verify that they will work as intended or that they won't change.

So Priya tells her colleague that a marketplace listing is no guarantee from Anthropic. The decision rests on whether the firm trusts the plugin's developer. She adds that tools shown on the page, such as `create_short_link` or `delete_short_link`, could change, since Anthropic cannot verify that they won't.